**Filing a ticket with Anthropic support about a bad Claude API response. We're HIPAA-enabled, so is it fine to paste in the patient record that triggered it?**

Leave it out. Under Anthropic's Business Associate Agreement (BAA), support tickets are one of the fields that are not expected to contain protected health information (PHI), which is any individually identifiable health information. The full set of such fields is:

- Workspace names
- User information (name, email, phone number)
- Billing data
- Support tickets

PHI in the Claude API typically appears in message content, attached files, and the file names or metadata associated with message content. Describe the problem in your ticket without patient details, and keep them out of workspace names, user information, and billing data too.